**Do I really have to open every model's overview page to learn how long Anthropic will keep it around? We use Claude Opus 4.8 plus a couple of others.**

No, a single page collects that. "Model deprecations" gives the lifecycle status and the retirement commitment for every Claude model, and Claude Opus 4.8 is only one of the models it covers. You'll find it at https://platform.claude.com/docs/en/about-claude/model-deprecations.

To show what those two items look like: the status of Claude Opus 4.8 is Active (legacy), meaning it remains available although Claude Opus 5.6 is now the current Opus model, and its retirement is not sooner than May 28, 2027. Look up the other Claude models in your stack on the same "Model deprecations" page.